An intern built an export job that copies the change history of an agent's notes into a spreadsheet. It always stops at 20 rows, although the store has clearly seen more edits than that.

The job calls List Memory Versions on Amazon Bedrock, a beta Claude API endpoint, and reads only the first page. A 200 response is a JSON object with two keys. `data` is an array of memory version objects, each recording one change, and `next_page` is an opaque pagination cursor that begins with `page_`:

```json
{
  "data": [],
  "next_page": "page_N"
}
```

The array is emptied here for brevity. To continue, the job sends the `next_page` value back in the `page` query parameter and repeats until `next_page` is `null`, which means no results remain. The `limit` parameter defaults to 20 and accepts 1 to 100, though `view=full` caps a page at 20.